After an outage, a telecom operator's post-mortem tool starts four agents at once on the same enormous incident log. Each opens with its own role line (timeline, root cause, customer impact, follow-ups), and input dominates the bill.

Prompt caching on the Claude API is a prefix match on exact bytes, and an entry is readable only once the response that writes it begins streaming. Parallel workers that each assemble a slightly different prompt over the same context therefore write one cache entry apiece and read none of each other's. Four agents produce four writes of the log.

When input cost dominates, two redesigns turn those writes into reads. The tool can run fewer lanes over a byte-identical shared prefix, with the log first and the role-specific text after the `cache_control` breakpoint. Or a single worker can make N sequential passes, here four, over the log.